**Which Deployment and Job names do I type with `earlierNames: true`?**

*Documented commands for self-hosted Claude Managed Agents mention `cma-server-migrate`, and our Kubernetes cluster has no such Job. We first installed 0.15.0.*

With `earlierNames: true` in the server values file, a deployment first installed on 0.15.0 or earlier keeps its earlier object names, so substitute them in commands:

| Object | Documented name | Your name |
| --- | --- | --- |
| Server's Deployment and Service | `cma-server` | `cma-onprem` |
| Migration Job | `cma-server-migrate` | `cma-onprem-migrate` |
| Each environment's Job | `cma-server-environment-<name>` | `cma-onprem-environment-<name>` |

The Job you're looking for is `cma-onprem-migrate`. Leave the `cma-server` namespace as written in those commands, since the setting doesn't affect it.